Lines of code written shows how much activity took place, but not necessarily how much value came from it. Anthropic makes this point when discussing how to judge an agentic coding pilot, which it says requires clear success criteria. To carry adoption past the early enthusiasts, organizations still face the central question "How do we measure ROI?" Both points come from Anthropic's guide to scaling agentic coding across an engineering organization.